**Case study: an evaluation tool that receives model names as text**

A small team built a Java tool that sends the same prompt to several Claude models and compares the answers. The tool used the Anthropic Java SDK, and the person running it supplied model names as strings. Some of those names belonged to models released after the SDK version in the build, so no constant existed for them.

The team first assumed that `Model` was a Java `enum` and that a missing constant meant waiting for a release. It is an open class. The SDK avoids plain `enum` types because they are not trivially forward compatible: a new enum value in a Claude API response could cause a runtime exception. Every enum-like class instead has an `of(String)` factory method that accepts any string.

The tool could build its request in either of two equivalent ways, since builder methods for these types often have a `String` overload that calls `of(...)`:

```java
Model model = Model.of("some-new-model");

MessageCreateParams params = MessageCreateParams.builder()
    .model("some-new-model") // same as .model(Model.of("some-new-model"))
    .maxTokens(1024L)
    .addUserMessage("Hello, Claude")
    .build();
```

The same gap appeared later with a beta feature, meaning a feature offered before general release to gather early feedback and test new functionality. Beta headers are represented by `com.anthropic.models.beta.AnthropicBeta`, which is open in the same way:

```java
AnthropicBeta beta = AnthropicBeta.of("some-new-beta-2026-01-01");
```

For the tool's default model, the team kept a typed constant, `Model.CLAUDE_OPUS_5`. Constants give auto-complete and deprecation warnings and are the preferred form. Strings and `of(...)` are meant primarily for undocumented or not yet supported values, until an SDK release includes them.